**Our results file has one row per case, yet the runner config mentions automatic reruns on failure. Should that worry me?** I'm about to tune a Claude-powered FAQ assistant against this eval.

It calls for two checks before you start hill-climbing (the loop of running the eval, changing the app and rerunning). First, find out which attempt fills that single row: whose grade, whose transcript and whose token usage get written when a case runs more than once. Second, confirm that the retry attempts show up in cost accounting instead of being silently absorbed. The `/claude-api hillclimb` flow raises both points while confirming the eval. It also scores strict per attempt by default, so a pass obtained only on retry is a fail unless you decide otherwise.